Tomorrow a developer hands her subtitle-timing bundle for Claude to colleagues at a video localization studio. A last read turns up two loose ends: a helper script imports a package that the instructions never mention, and one pointer is written `reference\timing.md`.

The bundle is an Agent Skill, a directory of instructions (`SKILL.md`), reference files and scripts. Both loose ends are pre-sharing checks for any Skill.

First, required packages should be listed in the instructions and verified as available. Availability depends on the platform: claude.ai can install packages from npm and PyPI and pull from GitHub repositories, while the Claude API has no network access and no runtime package installation. The Code execution tool documentation is the place to verify them.

Second, all file paths should use forward slashes, with no Windows-style paths. Claude navigates the Skill directory like a filesystem, so the pointer becomes `reference/timing.md`.